**Why does my `read:plugins` key 404 on our other org? Both sit under one parent, and I'm an admin in each.**

The key's reach is set by where it was created. In the Claude Enterprise Plugins API, `read:plugins` and `write:plugins` keys read and write only the organization they were created in, even when other organizations share the same parent. Naming a different organization in the `organization_id` query parameter of a `GET` request returns `404`, and the same happens to any key that can't read linked organizations.

You have two ways forward. One is a separate key created in the second organization, which is what writes there need. The other, for reads only, is a `read:org_audit` or `read:compliance_org_data` key created for all linked organizations.